Function sorts the commands, role sorts the agents, and rich resources accompany the skills in the advanced plugin example of the plugin-structure skill, found in Anthropic's claude-plugins-official repository. The command functions are CI, monitoring and admin; the agent roles are orchestration and specialized; the skill resources are references, examples and scripts. The example calls this layout of its `enterprise-devops` Claude Code plugin multi-level organization.